Version 1.5.0 of the `ant` CLI, Anthropic's command-line tool, was released on 2026-05-04 and added support for passing parameters over stdin, the standard input stream. The support covered two kinds of parameters: path parameters and query parameters. This release also introduced Workload Identity Federation, interactive OAuth and auth profiles.